Timezone issues, quirks in how NULL is handled, column names that confuse, and the difference between historical and current state tables are the pitfalls Claude is told to listen for when it asks about the typical mistakes of new analysts working with a company's data. The question sits under the heading Common Gotchas in data-context-extractor, a skill in the Data Analyst plugin of Anthropic's anthropics/knowledge-work-plugins repository.